**From checked tasks to an ongoing job**

Verified work is what justifies giving Claude a bigger assignment. After checking enough of its output on one kind of task, a person can hand over larger pieces that involve more continuous work and decision-making, up to a job that Claude runs on an ongoing basis. The decisions that return to the person are stated clearly. This gradual, per-task-type extension of trust is the recommended approach for Claude Tag.